A translation agency's agent runs checks on several documents at once. The results come back minutes later as bare text, with no document name, and some contain markup copied from the files.

With async tools on the Claude Messages API, a slow call's final `tool_result` arrives after its first running result. Each result should repeat what identifies the work, here the document name, which can help Claude tell calls apart. That applies to failed and stopped calls too. Real tool output is also untrusted text, so the result says where it came from and escapes angle brackets, `<` to `&lt;` and `>` to `&gt;`. In Python:

```python
def format_output(document, output):
    escaped = output.replace("<", "&lt;").replace(">", "&gt;")
    return f"Output of the check of {document}:\n" + escaped
```

An error message that quotes the output needs the same treatment.